**Comparison: release notes and the Claude Rearview Roadmap Review**

Anthropic's page for its webinar "Claude Rearview Roadmap Review: December 2026" set the session against release notes as a way of keeping up with Claude. According to Anthropic, Claude ships across chat, Cowork, Claude Code and the Claude Platform every month, and planning a rollout requires an organization to know both what changed and what matters most.

**The limit Anthropic saw in release notes**

Anthropic's stated objection was about relevance. Release notes, it said, can't tell a given organization which of the changes matter for it.

**What the webinar was announced to offer**

| Need | Announced webinar content |
|---|---|
| Knowing what changed | A review of changes across Claude apps, enterprise controls and the Claude Platform |
| Deciding what to switch on | The recent launches that are ready to turn on, plus their accompanying admin settings |
| Seeing a launch in use | One launch shown end to end in a full live demo |
| Asking questions | Open Q&A lasting 15 minutes |
| Setting things up | Directions to setup guides for everything covered |

The page used two different lists of product areas. Its description of monthly shipping named chat, Cowork, Claude Code and the Claude Platform, while its list of what attendees would learn named Claude apps, enterprise controls and the Claude Platform. The Claude Platform appears in both lists.